The grow-pipeline skill in Anthropic's small-business plugin has Claude write personalized outreach to prospects on a business owner's behalf, and it rules out one shortcut by name. Merging a company name into a template does not count as personalization. The skill supplies a test for a draft: "If the message could go to anyone with two words changed, it is not ready."